**Seeing which members were active in each project**

*I can get per-project totals from the Claude analytics API, but I'd like a breakdown by person. The example response shows a `user_id` on each row, and mine doesn't have one.*

A row's top-level `user_id` in Get Project Usage (`GET /v1/organizations/analytics/projects`) is present only when the request grouped by `user_id`. Send `group_by[]=user_id` to break projects out per member, and rows then carry a tagged user identifier such as `user_...`. Don't confuse it with the `user_id` nested inside `created_by`, which identifies whoever created the project. Once you group, sending `order_by`, or `order` without `order_by`, returns 400. Access requires a Claude Enterprise plan and an API key that has the `read:analytics` scope.